# Risk register: Managed Agents pilot on Claude Models on Google Cloud (Anthropic managed)

The pilot runs coding agents on the Google Cloud platform that Anthropic operates. "Unconfirmed" below means that support hasn't been verified either way.

**R1. The worker takes longer to build than estimated.** Self-hosted sandboxes are in beta here, and neither `ant beta:worker` nor the SDK worker helpers are supported. *Mitigation:* schedule time to write our own worker against the Environments Work endpoints.

**R2. The worker is given the wrong credential.** A self-hosted worker on this platform authenticates with Google Cloud credentials. An environment key isn't used. *Mitigation:* provision the Google Cloud credentials before development starts.

**R3. The agent design assumes memory stores.** Sessions running in a self-hosted sandbox here can't use them. *Mitigation:* remove that dependency from the design of those sessions.

**R4. Webhook-driven notifications don't arrive.** Managed Agents webhooks are unconfirmed on this platform. *Mitigation:* see whether the webhooks documentation page names the platform, and if it doesn't, test delivery before anything depends on it.

**R5. Someone swaps the model and loses fast mode.** Within Managed Agents here, Claude Opus 5.5 is the sole model that has it. *Mitigation:* pin latency-sensitive agents to Claude Opus 5.5.

**R6. Dashboards expect OpenTelemetry API spans.** Tracing of API spans (destinations) is available only if the API tracing documentation page names this platform. *Mitigation:* read that page before promising the dashboards.

**R7. Another unconfirmed feature slips in.** Thinking block-binding controls are an example. *Mitigation:* apply one rule to all of them. A feature with no documentation page, or with a page that omits this platform, gets reported to stakeholders as unconfirmed and tested ahead of any reliance on it.